A blocking error from a Claude Code hook usually leaves a trace in the transcript view, which opens with `Ctrl+O`. On most events, the transcript displays the message that came with the block, for example `Blocked: rm commands are not allowed`. A few events behave differently: on `ConfigChange` and `Elicitation`, among others, a blocking error produces no visible message.